**We run `anthropic_workspace_rate_limits` against two workspaces in the same organization. The `models` list for a given group should be identical in both, shouldn't it?**

It doesn't have to be. In this data source from the Anthropic Terraform provider, `items.models` is a list of Strings naming the models that an entry's limits apply to, aliases included. The list covers the models that the particular workspace has access to, so two workspaces can return different lists.

Watch for `null` as well. The attribute is `null` whenever `group.type` is not `"model_group"`, the group type that stands for a family of models. An entry for the Files API or the Message Batches API therefore has `null` there, not a list of model names.